Iterate or deprecate is the last step in the enterprise lifecycle of Agent Skills for Claude. It requires the full evaluation suite, the Skill's set of representative test queries, to pass before a new version is promoted. A Skill should be updated when its workflow changes or its evaluation scores decline. Deprecation is appropriate when evaluations consistently fail or when the workflow has been retired.